An esports tournament organizer switched on outbound restrictions for the pods that link Claude to its bracket server, yet a test shows those pods still reaching everything.

In the Helm chart of the Claude Enterprise MCP tunnel stack, limiting the tunnel pods' egress starts with this value:

```yaml
networkPolicy:
  egress:
    enabled: true
```

The value alone isn't enough. The policy takes effect only if the cluster's network plugin enforces NetworkPolicy, so the plugin is the thing to check here.

Once enforcement works, `networkPolicy.egress.mcpServers` decides which servers are allowed. While that list is empty, all pods in the release's namespace are allowed. The first entry ends that default. From then on, the organizer must list every MCP server that it routes to, including the bracket server even if it runs in the same namespace.